# Tutorial: pulling event details out of a sentence in Rust

This tutorial uses the Anthropic Rust SDK (beta) with `Model::ClaudeOpus5_6` to turn free text into a struct, then handles errors on an ordinary call.

**Step 1. Add the crates.** Structured outputs, where Claude replies with JSON that fits a type, depend on the SDK's `schemars` feature:

```bash
cargo add anthropic schemars serde --features anthropic/schemars,serde/derive
```

**Step 2. Describe the shape.** The struct derives `serde::Deserialize` and `schemars::JsonSchema`, the same pair used for tool inputs with `Tool::for_type::<T>()`.

```rust
#[derive(serde::Deserialize, schemars::JsonSchema)]
struct Meetup {
    venue: String,
    /// Ticket price in dollars
    price: f64,
}
```

**Step 3. Call `parse()` where `create()` would go.** The SDK deserializes the JSON, and `parsed_output` holds the outcome:

```rust
let params = MessageCreateParams::builder()
    .model(Model::ClaudeOpus5_6)
    .max_tokens(1024)
    .messages([MessageParam::user("Extract the meetup: Harbor Hall, tickets $12")])
    .build();
let reply = client.messages().parse::<Meetup>(params).await?;
let Meetup { venue, price } = reply.parsed_output?;
```

**Step 4. Handle failures on a plain-text call.** A second request, with its own parameters in `invite`, drafts an invitation. Failed calls produce a `CallError`:

```rust
match client.messages().create(invite).await {
    Ok(message) => println!("{}", message.text()),
    Err(CallError::Api(error)) if error.kind() == ApiErrorKind::RateLimit => {
        eprintln!("Rate limited: {error}");
    }
    Err(CallError::Decode(error)) => {
        eprintln!("{error}");
        if let Some(message) = error.unvalidated::<Message>() {
            println!("{}", message.id()?);
        }
    }
    Err(error) => return Err(error.into()),
}
```

The `Api` variant covers errors sent by the API, and `kind()` singles out the rate limit. `Decode` means the response didn't match its type. In that arm, `unvalidated()` returns an `Option`, and each field is read separately through a method that can fail, such as `id()`, in place of the `message.id` field.